When a landscape-design agent on Claude Sonnet 4.6 hits a hard drainage problem, it gets outside guidance mid-task. The developer prints that guidance in a debug panel to see why a layout changed.

This setup uses an advisor, and it needs attention when the Messages API code moves to Claude Sonnet 5.6. The developer tests the configured advisor with the new model and replaces it if Claude Sonnet 5.6 rejects it. The advice should also be expected to arrive encrypted, so a panel that assumes readable text needs reworking before the switch.

The advisor step applies to migrations from Claude Sonnet 5.5, Sonnet 5, Sonnet 4.6, Claude Haiku 5.5 and Claude Haiku 4.5. It isn't among the steps for Claude Sonnet 4.5 or Claude Sonnet 4.